`TODO` and error pages turn up among scraped copies of Zoom Contact Center reference documentation. They are parser artifacts, and because of them the scraped pages should not be taken as the canonical definition of the API. That warning is recorded in the Samples Validation Summary, which belongs to the contact-center skill of Claude's partner-built Zoom plugin in anthropics/knowledge-work-plugins.